**Q: I figured that once our Google Cloud identity was federated with Claude Tag, Claude could read our Drive files if I granted enough IAM roles. I keep adding roles and still get 403. Which one am I missing?**

No IAM role will fix this. A Claude Tag federated connection always requests the `https://www.googleapis.com/auth/cloud-platform` scope, and the Google Drive, Calendar, and Gmail APIs need an OAuth scope of their own. They answer 403 for insufficient scopes whatever IAM allows, so a federated connection can't reach them.

Connect Drive, Calendar, or Gmail another way, through a separate connection. If a channel ends up with both that connection and the federated one, keep the two from covering the same host.